**My agent quits before the build finishes**

*My Messages API loop is the usual `while stop_reason == "tool_use"`. I answer my build tool with `status: "running"`, Claude says the build has started, and the program exits. Why?*

Your loop treats the end of Claude's turn as the end of the job. With async tools, ending a turn while a call is still running is normal and doesn't end the work. A loop that stops on `end_turn` has the same flaw as your `while` condition. Keep track of the calls that have no final result yet. If any remain when the turn ends, wait for the work to finish, then send its `tool_result` for the same `tool_use_id` in a new `user` message and continue the loop.